On Amazon Bedrock and on Claude on Google Cloud (Google Managed), customers can get Anthropic's misuse detection operated by their cloud provider, with data kept inside that cloud's boundary from end to end. The same offering can also be used on the Claude Platform and on Claude Platform on AWS. Microsoft Foundry was not yet supported when the public beta opened, though Anthropic described that support as coming soon. The offering is Enterprise Frontier Safeguards, known as EFS.